Two weeks ago, Kwame tried Claude Code on Amazon Bedrock with a key he had set to expire months away. The experiment went well, and his team now plans to use the setup in production. He is unsure whether to keep the same key.

What he holds is a long-term Amazon Bedrock API key, a bearer token used in place of AWS credentials. AWS issues two types:

* **Short-term keys** last up to 12 hours, and AWS prefers them over long-term keys for production environments.
* **Long-term keys** stay valid until an expiration date you set, and AWS recommends them only for exploration.

His key suited the trial, but production points to a short-term key. Claude Code reads either type from the same variable:

```bash
export AWS_BEARER_TOKEN_BEDROCK=your-bedrock-api-key
```